Any rewrite made by a shared proxy lands in another developer's conversation history, often out of that developer's sight and beyond their ability to fix. With Claude models that have preserved thinking, edits to earlier messages, tools or the system prompt can invalidate the thinking after them. The Claude API can then reject the request, and the library, proxy or gateway in the middle should not mask that rejection. What the caller needs to see is the 400 error from the prefix check.